**Q: My vault credential's URL ends in a slash and the MCP URL on my Claude Managed Agents agent doesn't. That shouldn't break authentication, right?**

Right. In Claude Managed Agents, MCP authentication goes through vaults, which hold third-party credentials that a session references. The credential's `mcp_server_url` must point at the same server as the agent's `mcp_servers[].url`, and both URLs are normalized before they are matched. Host case, a default port and a trailing slash make no difference, so `https://MCP.example.com/mcp/` matches `https://mcp.example.com/mcp`.

Three differences do count: a different path, a different subdomain or a non-default port. `https://mcp.example.com:8443/mcp` would not match `https://mcp.example.com/mcp`. When no credential matches an MCP server, the connection is made unauthenticated.